**How to install, run and test `shopping_agent_sdk`**

`shopping_agent_sdk` is the Claude Agent SDK runtime of the shopping agent in Anthropic's `anthropics/commerce-agents` repository.

**1. Install.** Run `scripts/install.sh`, which installs the package and its dependencies. The CLI that the SDK starts is bundled with `claude-agent-sdk`.

**2. Supply credentials.** Either set `ANTHROPIC_API_KEY` or rely on a Claude Code installation that is already authenticated. For other platforms, read `docs/deployment.md`; the platform is selected through the CLI's environment.

**3. Try the console.** The first command opens a chat with the mock store, and the second sends one request.

```bash
python shopping-agent/runtime-agent-sdk/main.py
python shopping-agent/runtime-agent-sdk/main.py --once "a light tent for two under $250"
```

Four things are printed: the reply, each presentation payload as JSON, the tools that were called, and the cost.

**4. Call it from Python.** `make_options` builds the options and a toolset, and `run_turn` sends a message and collects the outcome. Leaving out `backend` gives you the mock.

```python
from claude_agent_sdk import ClaudeSDKClient
from shopping_agent_sdk import make_options, run_turn

options, toolset = make_options(backend=MyStorefrontBackend())
async with ClaudeSDKClient(options=options) as client:
    result = await run_turn(client, "I need a tent for two people", toolset=toolset)
```

Read the reply from `result.text`, the items to render from `result.ui` (a list shaped like `{"component": ..., "payload": ...}`), and the tool names in call order from `result.tool_calls`.

**5. Run the tests.**

```bash
pytest shopping-agent/runtime-agent-sdk/tests
```

No credentials are needed, and the registered tools are called in-process. The suite also checks the registered tool surface against `shopping_agent.tools.registry`, which keeps the package from drifting behind the core.